**Chat A made a deck and chat B edited it. What happens to the deck when chat A goes away?**

In Claude Desktop on third-party (3P) 20.3155.0 or later, it can stay. The rule covers live artifacts (interactive pages), designs, and decks, and depends on who deletes chat A.

With automatic deletion of idle sessions, the artifact is deleted with the last of the chats that changed it, or later if it is still in use. Before version 20.10192.0, a change made in a task or a Code session doesn't keep it.

When the user deletes chat A, the artifact stays if another chat, a task, or a Code session also changed it. If another chat changed it, automatic deletion can still remove it with the last of those chats.